An architect, Rafael, types into Claude Desktop on third-party (3P) on Windows: "Go ahead and add the drawings folder on `Z:\` yourself." He expects the agent to pick up the network location without any action from him.

The agent cannot do that. Only the user can attach a network-drive path as a workspace folder, meaning a folder whose files the agent may work with in the session. Rafael has two ways to do it: choose the mapped drive's folder in the folder picker, or click **Allow** if Claude Desktop asks whether the agent may access that folder. The user-only rule is a security boundary. The path also has to be on a mapped drive letter, since raw UNC paths such as `\\server\share` are not supported.